# From a Python function to a tool Claude can call

The Python Agent SDK (`claude_agent_sdk`) turns application code into MCP tools in three layers: a decorator, a server, and the options object.

The first layer is `tool()`. Calling it with a name, a description and an input schema gives back a decorator, and applying that decorator to an async function yields an `SdkMcpTool` instance. The function takes one `args` dict and hands back a dict whose `content` key holds a list:

```python
from claude_agent_sdk import tool
from typing import Any


@tool("greet", "Greet a user", {"name": str})
async def greet(args: dict[str, Any]) -> dict[str, Any]:
    return {"content": [{"type": "text", "text": f"Hello, {args['name']}!"}]}
```

A fourth argument, `annotations`, accepts `ToolAnnotations`, a set of behavioral hints about the tool. Every field in it is optional, and clients shouldn't base security decisions on the hints.

The second layer is `create_sdk_mcp_server(name, version="1.0.0", tools=None)`. It builds an MCP server that lives in-process, inside the Python application. It needs a unique `name`, takes the decorated functions as a list, and returns an `McpSdkServerConfig`.

The third layer hands that config to `ClaudeAgentOptions.mcp_servers`:

```python
from claude_agent_sdk import tool, create_sdk_mcp_server, ClaudeAgentOptions


@tool("add", "Add two numbers", {"a": float, "b": float})
async def add(args):
    return {"content": [{"type": "text", "text": f"Sum: {args['a'] + args['b']}"}]}


@tool("multiply", "Multiply two numbers", {"a": float, "b": float})
async def multiply(args):
    return {"content": [{"type": "text", "text": f"Product: {args['a'] * args['b']}"}]}


calculator = create_sdk_mcp_server(
    name="calculator",
    version="2.0.0",
    tools=[add, multiply],
)

options = ClaudeAgentOptions(
    mcp_servers={"calc": calculator},
    allowed_tools=["mcp__calc__add", "mcp__calc__multiply"],
)
```

Two names identify this server. `calculator` is the `name` given at creation, while `calc` is the dictionary key in `mcp_servers`. The entries in `allowed_tools` are built from the key `calc`.